Webex Meetings, a plugin in the Claude marketplace, provides eight tools. Its listing gives them in this order:

```
webex-list-meetings
webex-create-meeting
webex-update-meeting
webex-delete-meeting
webex-get-meeting-status
webex-get-meeting-summary
webex-list-recordings
webex-list-transcripts
```

Every tool name begins with the prefix `webex-`. Six of the names refer to meetings, one refers to recordings and one refers to transcripts.